"Getting Support" in the Zoom plugin's Video SDK troubleshooting reference is a four-step list for Zoom Video SDK developers. First, collect SDK logs. Second, note the SDK version and platform. Third, document the steps to reproduce the problem. Fourth, contact Zoom Developer Support at https://devsupport.zoom.us/. The reference, part of a partner-built Claude plugin, also lists the Zoom developer forum at https://devforum.zoom.us/ as a resource.